**Q: Enterprise Frontier Safeguards is zero data retention and we've signed a BAA with Anthropic, so PHI should be fine in that Claude workspace, shouldn't it?**

No. Do not send protected health information (PHI) to a workspace that uses Enterprise Frontier Safeguards (EFS).

EFS, which is in beta, does provide Zero Data Retention (ZDR) for eligible organizations that use Claude's most capable models, but that doesn't make it suitable for PHI. It is not a HIPAA-eligible service, and your Business Associate Agreement (BAA) does not cover it. Having a BAA in place doesn't change the rule for an EFS workspace, so workloads that contain PHI need to run somewhere else.